# Briefing: Lovable in the Claude Marketplace

**What it is.** Lovable is an app building platform powered by Claude, and it has a listing in the Claude Marketplace. The listing presents it as a product that lets anyone build, manage and run apps or websites.

**Who would use it at work.** The intended users are not limited to technical staff. According to the listing, Lovable gives everyone in the workplace a way to build four kinds of thing on their own: internal tools, landing pages, experiments and campaigns. The stated benefit is that these people do not have to wait for technical resources, and their projects do not have to compete with existing product priorities.

**How it relates to Claude.ai.** Lovable now has a native connection to Claude.ai. The listing's claim is that this connection lets a user move from an idea to a deployed app, with ideation, building and shipping happening "in one motion."

**How to buy it.** Lovable is available through the Claude Marketplace. An organization that already has an Anthropic commitment can apply that commitment to the purchase. This option depends on the commitment existing beforehand. The listing also invites readers to "Contact our team to find the right path for your organization."

**Whose claims these are.** The statements about avoiding waits and about shipping in one motion are the listing's own description of the product.